Whenever the decider, the external process that approves requests, supplies a credential, whatever credential headers the client sent (`authorization`, `proxy-authorization`, `cookie`, `x-api-key`) are stripped before the new one goes in. Two other kinds of client data are kept from the upstream on every request: request trailers, and hop-by-hop headers however they are spelled. Both guarantees are listed among the things a client cannot do through srt-proxy, the standalone proxy of Anthropic's Sandbox Runtime.